**"Not eligible, except..." What's the except?**

*A colleague summarized zero data retention for Claude Managed Agents as "no, with a footnote" and then went on leave. How many footnotes are there, and what do they say?*

There is exactly one. Claude Managed Agents, currently in beta, is not eligible for zero data retention (ZDR), and the sole exception is self-hosted Managed Agents under Legacy ZDR. Both parts of that phrase have to be true: the Managed Agents setup is self-hosted, and it is under Legacy ZDR. In any other case, the status stays "Not eligible".

Keep in mind that sessions are stateful resources whose transcripts persist until you delete them. The exception also concerns ZDR only. HIPAA ineligibility applies to all Managed Agents sub-features.